**Choosing a usage report resource in Rust**

The item type that a program needs decides which organization usage report it calls in anthropic-sdk-rust, Anthropic's Rust SDK. For a page of `BetaAnalyticsUsageUsersItem` values, served by `GET /v1/organizations/analytics/user_usage_report`, pass `UserUsageReportListParams` to `client.beta().organization().analytics().user_usage_report().list`. For a page of `BetaAnalyticsUsageReportTimeBucket` values, served by `GET /v1/organizations/analytics/usage_report`, pass `UsageReportListParams` to `client.beta().organization().analytics().usage_report().list`. Both resources are beta, and neither offers any method besides `list`.

```rust
// params: UserUsageReportListParams
let page = client
    .beta()
    .organization()
    .analytics()
    .user_usage_report()
    .list(params)
    .await; // Page<BetaAnalyticsUsageUsersItem>
```